**How one Claude Tag session could read another's transcripts and memory**

Memory that Claude saved in a private Slack channel or a group DM, along with transcripts of earlier sessions, can become readable and editable by a session that runs afterward. This happens with Claude Tag in a self-hosted environment when sessions use the same container or disk, because the earlier data is still there. The cause is shared containers, and the prevention Anthropic strongly recommends is a fresh container or VM for each session.